A real-estate startup runs two Claude products. A listing-description writer calls the Messages API through the SDK, and a market-research agent runs on Managed Agents. The team wants both to recover when a model declines a request, ideally with one shared setting.

Only the listing writer can use client-side fallback, the SDK middleware that retries a refused request on the next model in a list. The feature is in beta on select models and works only on the Messages API. The team adds the middleware to the writer's client and calls the SDK's beta Messages methods, such as `client.beta.messages.create` in Python, since those are the calls that it handles.

Managed Agents doesn't offer client-side fallback. For the research agent, the team handles the refused turn as Anthropic's "Refusals and fallback" guide describes.